Andy Fang, co-founder of DoorDash, posed a challenge to his entire team: use AI to get projects done in 3 to 5x less time. He set it after Claude had been adopted broadly across the organization and DoorDash was seeing what he called "massive increases in throughput." On Office Hours with Boris Cherny, he gave an example: a project that would have taken 12 weeks the year before should be finished in four weeks at most.